A spreadsheet add-in uses the Claude API to write date-handling functions, and its eval runs unit tests on each generated function. Nearly everything passes, but users keep reporting errors around leap years. None of the tests happens to include one.

A test-based grader, where passing tests decides the score, can be too lenient: if the tests aren't thorough enough, wrong answers get through and the pass rate is inflated.

The check is simple. Write a deliberately wrong-but-plausible answer by hand and confirm that the grader fails it. For this add-in, that could be a tidy function that treats every February as having 28 days. If the grader passes that function, the tests need more cases before the eval's numbers can be used to compare models or prompts.